Anthropic Interviewer, the research survey tool on Claude Free, Pro and Max, has its data handling described in the Anthropic Privacy Center according to when a session was completed. One article explains how Anthropic collects and uses responses from sessions completed in December 2025. A separate article covers sessions completed after March 23, 2026. A participant should check the completion date of their interview to know which of the two descriptions applies to their responses.